Before launching a bike-rental assistant, its developer wants a short Python experiment: capture the fleet server's tools, then reuse that capture without the server being asked again.

Pinned tool lists in the MCP connector (beta) do this for remote Model Context Protocol (MCP) servers, in two Messages API calls. The first leaves the `mcp_toolset` unpinned and receives an `mcp_tool_listing` block. The second copies that block's entries into the toolset's `tools` field. This version uses Claude Opus 5.6:

```python
import anthropic

client = anthropic.Anthropic()

mcp_servers = [
    {
        "type": "url",
        "url": "https://example-server.modelcontextprotocol.io/sse",
        "name": "example-mcp",
        "authorization_token": "YOUR_TOKEN",
    },
]
messages = [{"role": "user", "content": "What tools do you have available?"}]

first = client.beta.messages.create(
    model="claude-opus-5-6",
    max_tokens=1024,
    betas=["mcp-client-2026-09-15"],
    mcp_servers=mcp_servers,
    tools=[{"type": "mcp_toolset", "mcp_server_name": "example-mcp"}],
    messages=messages,
)

listing = next(block for block in first.content if block.type == "mcp_tool_listing")

second = client.beta.messages.create(
    model="claude-opus-5-6",
    max_tokens=1024,
    betas=["mcp-client-2026-09-15"],
    mcp_servers=mcp_servers,
    tools=[
        {
            "type": "mcp_toolset",
            "mcp_server_name": "example-mcp",
            "tools": [
                {
                    "name": tool.name,
                    "description": tool.description,
                    "input_schema": tool.input_schema,
                }
                for tool in listing.tools
            ],
        },
    ],
    messages=messages,
)

print([block.type for block in second.content])
```

The printed types include no `mcp_tool_listing`. Send just one MCP beta header, one that your platform accepts.